**Q:** My understanding is that the advisor is a lighter helper model, so I'd run my strongest model at the top level and put a smaller one on the advisor tool. Correct?

**A:** That is backwards. With the Claude API's advisor tool (beta, server-side), the request's top-level model is the executor, and the model set on the tool is the advisor. The advisor must be greater than or equal to (>=) the executor, so the advisor slot cannot hold the lesser model of the two. An invalid pair makes the API return a 400 error. A valid arrangement is `claude-sonnet-5-6` as the top-level executor with `claude-opus-5-6` as the advisor. In the Go SDK, those go in `BetaMessageNewParams.Model` and in the `Model` field of `anthropic.BetaAdvisorTool20260301Param`, respectively.